**We use Claude through a cloud platform and want to try Opus 5.6 or Fable 5.2 next sprint. Anything to verify before the first call?**

Yes, check the model-specific data retention requirements. Claude Opus 5.6 (`claude-opus-5-6`) and Claude Fable 5.2 (`claude-fable-5-2`) both require 30-day data retention, although some organizations qualify to use them with zero data retention (ZDR). The check applies to two groups: organizations on a cloud platform, like yours, and organizations with a ZDR arrangement.

If your configuration doesn't meet a model's requirements, the Claude API answers with a 400 error. A well-formed request that succeeds on Claude Sonnet 5.6 or Claude Haiku 5.5, which don't require 30-day retention, can therefore fail on these two models.